Can the user answer without scrolling? That check decides whether a turn of setup questions is too long. The numeric limit is 2-3 answerable prompts per turn, and bundling does not get around it, because a single question split into 5 subparts counts as 5. Structured tap-through questions are favored where possible since they need no scrolling or typing. Claude receives this batch-size rule from the employment-legal plugin's cold-start-interview skill, published in the anthropics/claude-for-legal GitHub repository.